`/claude-api hillclimb` offers two ways to learn the output shape of an eval before it starts improving a Claude-powered app. One is to run the eval a single time, which shows the shape and also confirms that the eval works. The alternative is to work from a recent results file, if the developer has one handy.